**Not approved** is a status in the **Sign-up with Claude** column of a connector's row in the Claude Console. It reports the result of Anthropic's review for sign-up from your connector, the Signing in with Claude beta feature that offers **Continue with Claude** to people who add the connector. The status isn't final, because you can request the review again. To find out why the connector wasn't approved, contact Anthropic support.